`managedMcpServers` is a Claude Code setting that hands remote MCP servers to every user in an organization while letting them keep the servers they add themselves. It takes effect only from a managed settings source: server-managed settings, a gateway policy, `managed-settings.json`, an MDM profile, or the HKLM registry. Users can't delete these servers locally; `claude mcp remove` answers with `MCP server "<name>" is provided by your organization (managed settings) and cannot be removed locally.`